**Voice mode in Claude Cowork and Claude Code**

Voice mode, the beta feature in which a user speaks to Claude and Claude speaks back, cannot be used with Claude Cowork or Claude Code. Dictation, which converts speech to text for entering prompts, is available in both products. A consequence of this gap is that Claude voice mode is not able to reference the projects and skills a user has set up in Cowork.